"this is not YAML" is the refusal that Claude Approvals gives when it can't take a policy file, such as `.claude/approvals.yml`, as YAML. Claude Approvals is a check on GitHub pull requests that reports who still has to approve. The message names a line. Look near that line for a quote that doesn't close, a bracket that doesn't close, or a tab. Use spaces for indentation. This one refusal makes the entire policy file unusable until it is fixed.